A middle school teacher asked Claude for a small flashcard tool, and the artifact that opened beside the chat shows an error message where the cards should be. An artifact is something Claude makes for you to edit and share, such as a document, dashboard, or interactive tool. She has been retyping the error text by hand and isn't sure she got it right.

Claude has a button for this. Near the error message, she can click "Try fixing with Claude," which copies the error details into a new message. She still has to send that message herself. Claude then diagnoses the issue, suggests a fix, and attempts the repair. Success isn't guaranteed, and some errors need more troubleshooting after the first try. Artifacts are available on Free, Pro, Max, Ultra, Team, and Enterprise plans.